**Compatibility note: two versions that shape a shared TypeScript streaming helper**

An internal helper used by several teams streams tool-using Claude API conversations. Its callers differ in two ways that matter: the Claude model they request and the release of `@anthropic-ai/sdk` they have installed.

**The model governs `thinking`.**

| Model | Setting |
|---|---|
| Fable and Mythos 5/5.1/5.2, Opus 4.6 and later, Sonnet 4.6 and later | `thinking: {type: "adaptive"}` |
| Older models | `thinking: {type: "enabled", budget_tokens: N}` |

Dropping the parameter is equivalent to adaptive on Claude Opus 5 and later and Claude Sonnet 5 and later. That group does not include Opus 4.6 or Sonnet 4.6, so the helper writes the adaptive setting explicitly for every model in the first row.

**The SDK release governs tool construction.** `eager_input_streaming: true` makes tool input stream as it is generated, and its placement changed at 0.136.0:

```typescript
const spec = {
  name: "get_weather",
  description: "Get current weather for a location",
  inputSchema: z.object({ location: z.string() }),
  run: async ({ location }) => `72°F and sunny in ${location}`,
};

// 0.136.0 and later: an option of betaZodTool
const current = betaZodTool({ ...spec, eager_input_streaming: true });

// before 0.136.0: spread onto the returned tool
const legacy = { ...betaZodTool(spec), eager_input_streaming: true };
```

**The loop structure is shared.** Whichever tool form applies, the helper passes the tool to the beta tool runner, `client.beta.messages.toolRunner`, with `stream: true`. An outer `for await` walks the runner's iterations, each of which is one message, and an inner `for await` handles the events of that iteration.